**Keeping earlier chats listed in a temporary outage profile**

A consultant at Yusuf's firm asks whether last week's conversations will still appear in Claude Desktop after IT applies its emergency fix. The firm's bootstrap server, the HTTPS endpoint that returns each user's configuration, is down, and Yusuf is preparing a profile with `bootstrapEnabled` set to `false` so that the app uses the profile's settings.

The key that keeps users' earlier chats listed is `deploymentOrganizationUuid`, and what Yusuf does with it depends on the server:

* If the server sends a `deploymentOrganizationUuid`, he adds that same value to the profile.
* If the server sends none, he removes the key from the profile.
* If `bootstrapUrl` points at the Enterprise Admin Console, he uses the UUID in that URL.

He also keeps retention periods out of the profile, because they can delete idle sessions irrecoverably.